**Running a different status line program per operating system in Claude Desktop**

An organization with mixed devices can give each system, named `win32`, `darwin` or `linux`, its own status line program in Claude Desktop. Systems without an entry fall back to the program defined in the setting itself. The ability shipped in v4.16336.0 on 2026-11-03. Rolling it out early has a cost: a device still on an older version throws out the whole setting and displays no status line, so the update must reach every device first. The member to add is `platformOverrides`, inside `sessionStatusLine`.